At a university lab, a doctoral student named Amara clicks the item in Claude Desktop that creates a compute machine for her Claude Code session, and it never finishes. In a terminal, the lab's tool normally asks her to log in first, and large machines sometimes take a quarter of an hour to build.

The item comes from an `sshHostCommands` entry, which tells Desktop which program creates a remote machine and prints its host. Desktop starts that program without a terminal or input, so no login prompt can be answered. If the program needs users to sign in, they must sign in from a terminal first, which Amara does before she selects the item again.

Desktop also stops the program after 10 minutes, so the lab's command has to finish within that time. A machine remains if the command made it and Desktop didn't save its host, until someone deletes it with the tool.